# Briefing: confidential material in the Clinical Trial Forecast skill's project.json

**Subject.** How the `forecast_scope.md` prompt of the Clinical Trial Forecast skill (anthropics/life-sciences on GitHub) handles confidential input when Claude writes project.json, the configuration file for a trial success forecast.

**What comes in.** Besides the verbatim request in `question.md` and the focal trial's registry record at `raw/ctgov/{{focal_nct}}.json`, a run may include `intake/notes/background.md`, background supplied by the person. The default for that file is confidential. Material that is plainly public, such as a press release or a publication, is the exception.

**What goes out.** All project.json fields other than `notes` are passed to the steps that search the web. For that reason the prompt instructs Claude to keep anything the background marks as confidential out of them.

**The public thesis.** The web-enabled researchers never see `question.md` or the background. They get `public_thesis` instead, a restatement of the request that covers the trial, what is being forecast, and any guidance on where to look.

**The drug itself.** The `asset` field describes the drug under test through `name`, `code` (a sponsor code, or `""`), `developer`, `modality` and `stage`, plus a `public` flag. That flag is true for a drug named in a public registry record, which is the usual case. Claude sets it false only if the person asks for the drug to be kept confidential.

**Effect on registry searches.** The list `registry.pathway_interventions` names 5-25 drugs on the same target or pathway, along with direct competitors, whose trials are pulled in any condition. The drug under test belongs on that list when it is public.